# Continuous and Binary Endpoints Compared in the Clinical Trial Protocol Skill's Calculator

Step 4 of the clinical-trial-protocol skill, in Anthropic's `anthropics/life-sciences` repository, gives two command templates for `scripts/sample_size_calculator.py`. A continuous endpoint is a mean or score change, and a binary endpoint is a proportion, success rate or response rate. The two commands differ only in the type flag and in the two values that describe the expected result.

| | Continuous | Binary |
|---|---|---|
| Type flag | `--type continuous` | `--type binary` |
| First input | `--effect-size`, provided by the user | `--p1`, the control-group proportion |
| Second input | `--std-dev`, provided by the user | `--p2`, the treatment-group proportion |

Both commands end with the same five lines:

```bash
  --alpha [user provided or 0.05] \
  --power [user provided or 0.80] \
  --dropout [user provided or 0.15] \
  --design superiority \
  --output waypoints/02_sample_size_calculation.json
```

The bracketed values show the defaults. Unless the user supplies custom numbers, alpha (the Type I error rate) is 0.05, power is 0.80 and expected dropout is 0.15, for either endpoint type. Results go to the same JSON file in each case.

The design flag reads `--design superiority` in both templates. The calculator takes no non-inferiority margin, so it is unable to size a trial that aims to show an intervention is not worse than control. For that reason the skill instructs Claude not to run the script for a non-inferiority design. The rule applies whether the design was stated in Section 4 of the protocol or chosen by the user during the prompt for statistical parameters.